**BM25 and the weighting of rare terms**

Retrieval-augmented generation (RAG) pipelines can find text in two ways. Semantic search uses embeddings to locate content that is conceptually related to a question. Lexical search uses classic text search to locate exact keyword matches. The Claude Academy course "Claude with Amazon Bedrock" teaches both, and for the lexical side it uses BM25, short for Best Match 25, a popular lexical search algorithm in RAG pipelines. BM25 is used next to semantic search for cases that call for precise keyword matching.

A query passes through four steps in BM25:

1. **Tokenize the query.** The user's question is broken into individual terms.
2. **Count term frequency.** The algorithm checks how often each term appears across all documents.
3. **Weight terms by rarity.** A term that is used less frequently receives a higher importance score.
4. **Score documents.** The algorithm finds the text chunks that hold more instances of the higher-weighted terms.

The third step carries the central idea. Common words like "a" or "the" matter far less to search relevance than a rare term does. Take the two-term query "a INC-2023-Q4-011", in which the second term is an incident ID. The word "a" has a frequency of 5 and is given low importance. The ID has a frequency of 1 and is given high importance. When the chunks are scored in the fourth step, the ID therefore counts for much more than the word "a".